Even a minimal C# call that names no version is versioned. This snippet sets only a token limit, a message and a model:

```csharp
using Anthropic;
using Anthropic.Models.Messages;

AnthropicClient client = new();

MessageCreateParams parameters = new()
{
    MaxTokens = 1024,
    Messages = [new UserMessageParam { Content = "Hello, Claude" }],
    Model = Model.ClaudeOpus5_6,
};

var message = await client.Messages.Create(parameters);
```

The request still runs against a specific API version, since all Claude API requests use one. With the Anthropic C# SDK, that version is whichever was current at the release of the SDK's major version.